**Letting the model choose the next step**

Farah, a data analyst who codes, is wiring up an assistant for her team's reporting system. She cannot predict which step a conversation will call for, and she is tired of writing buttons for each case. She wants the model itself to decide when a report gets refreshed.

In the Model Context Protocol (MCP), that placement of control points to Tools. The MCP specification version 2026-07-28 lists Tools as the model-controlled server primitive: functions exposed to the LLM to take actions. A primitive is a building block that an MCP server provides.

Farah exposes the refresh function as a Tool on her MCP server. Had she wanted a teammate to trigger a template, she would have used Prompts, which are user-controlled. Data attached and managed by the client would be Resources, which are application-controlled.